**Q: What usually breaks in a Claude Cowork deployment? I'd like to catch it before launch.**

Endpoint and network issues are the most common cause of Claude Cowork deployment problems, so verify that your device fleet and network can support it while you are still planning. Confirm three things:

1. The required domains are allowlisted.
2. Devices meet the minimum OS versions.
3. Any proxy or firewall rules permit Claude Cowork traffic.

Don't assume that working claude.ai access covers this. On Enterprise plans, Cowork used as a separate option runs locally by default on each user's machine, so its infrastructure requirements differ from those of claude.ai.